A researcher recorded benchmark scores with `claude-opus-4-8` and does not want a reviewer to swap the name, since the numbers belong to that model. The `model-check` command of the Claude Cookbooks repository allows for this case. It treats `claude-opus-4-8` as superseded, which means still served but with a newer model in the same family.

By default, Claude recommends updating a superseded model to the latest in its family. The exception applies when the file pins the model for a documented reason, and the command names three: pricing tables, recorded eval or benchmark results, and model-specific billing behaviour. In that case Claude is told to "note the pin and move on". The researcher should therefore document in the file why the model is pinned. Without a documented reason, the update recommendation applies.